**Q: `setVideoParams` seems to do nothing in my Zoom RTMS client. A colleague told me the call order matters and that video has to be configured before audio. Is she right?**

She is. The RTMS troubleshooting guide in the partner-built Zoom plugin, part of Anthropic's knowledge-work-plugins repository, describes an SDK bug in which video parameters are ignored when they are set after audio parameters. Its workaround is to call `setVideoParams` first, `setAudioParams` second, and only then join:

```javascript
// CORRECT ORDER
client.setVideoParams({ codec: 7, fps: 25 });
client.setAudioParams({ codec: 4, sampleRate: 3 });
client.join(payload);
```

If your code currently calls `setAudioParams` first, swap the two lines.